The `environment_variable` credential in a Claude Managed Agents vault covers services that are not MCP servers: CLIs, SDKs and direct API calls. Its value is substituted at egress, meaning as traffic leaves the sandbox, so the sandbox itself sees only a placeholder. The protection has one stated limit. If a service sends the secret back, the sandbox can see it. Like other vault credentials, it reaches a session through `vault_ids`.